Devon leads developer tooling and has been polling colleagues in chat to learn whether they are adding, switching on or removing Claude Code add-ons. The answers are slow and incomplete.

The Compliance API already logs these changes. The activity type `claude_code_user_plugins_updated` (object `ClaudeCodeUserPluginsUpdated`) is recorded when a user's Claude Code plugin selections, meaning which plugins are installed and enabled, are updated on Anthropic servers.

```
GET /v1/compliance/activities?activity_types[]=claude_code_user_plugins_updated
```

For each record, Devon reads `keys_written_count`, the number of plugin selections that were added or whose enabled state changed, and `keys_deleted_count`, the number removed. Either count may be missing or null. The boolean `deleted_all` is true when all of the user's plugin selections were removed in one request. Because `keys_written_count` covers both additions and toggles, it is not a count of new installs alone.